Reflection-based assignments are a type of AI Fluency assignment in Claude Academy's Teaching AI Fluency course. They develop metacognitive awareness, meaning awareness of one's own thinking, through work such as learning journals and personal policy statements. The course attaches a caution to this type: reflection-based assignments need variety, because without it students can become fatigued.